**A generated snippet uses `stream.GetFinalMessage()` and won't compile**

*A coding assistant wrote my Claude API streaming code in Go and ended it with `stream.GetFinalMessage()`. Is the method just named something else?*

That snippet is wrong. The stream that `client.Messages.NewStreaming` returns in the Go SDK has no `GetFinalMessage()` method. You build the complete message yourself by passing every event to `Accumulate` on an `anthropic.Message` while you read the stream. Replace the generated ending with this:

```go
message := anthropic.Message{}
for stream.Next() {
    if err := message.Accumulate(stream.Current()); err != nil { log.Fatal(err) }
}
if err := stream.Err(); err != nil { log.Fatal(err) }
```

Note where the call lives: `Accumulate` is a method of the message, and it runs inside the loop. Afterward, `message.Content` holds the complete response.